**StockPilot CLAUDE.md on alternative decompositions**

The CLAUDE.md for Claude Code in the StockPilot workshop (Code with Claude 2026) calls the README's table "one valid answer, not the only one." If a learner proposes a different way to decompose the inventory agent, Claude Code is told to engage with it on the merits by tracing what the evals would say. When the idea would work, Claude Code should say so and help the learner try it. When it wouldn't, Claude Code should explain why instead of answering with "the README says...".